Marco lets an automated bot merge dependency updates for his Rust scheduling service, and he needs to know which upgrades of the Claude client deserve a human look. Anthropic's Rust SDK, the `anthropic` crate, follows SemVer as Cargo defines it, the versioning rules described at https://doc.rust-lang.org/cargo/reference/semver.html.

One exception matters to him: items in `beta` modules may change in a minor release. If his service uses anything from those modules, a minor version bump can require edits, so he should review such updates instead of merging them unread. He should also keep in mind that the SDK as a whole is a public beta. It is pre-release software, and breaking changes that require updates to his code may occur as development continues.